**Update Bundle Repositories: five exceptions to refusing a former name**

Update Bundle Repositories (Claude Tag API, beta, Claude Enterprise only) normally refuses a GitHub name that has changed. It accepts the former name if another repository or GitHub organization took it, you're allowed to add that one, and one of these cases applies:

1. The request includes the renamed repository's current name too.
2. The list changed after the rename, so the Bundle stores the new name.
3. Two renames happened with no stored-name update between them, and you send the middle name.
4. The repository was deleted or transferred.
5. The entry is `owner/*`, and another connected GitHub organization took the name.